**Click, type, Enter in one turn, and the click fails. Show me the reply.**

For Claude's browser use tool (`browser_toolset_20260801`), you return one error result and two halt results. The failed call carries your own error text. The later calls aren't run, but each is answered with `is_error: true` and a fixed sentence that must match exactly:

```json
[
  { "type": "tool_result", "tool_use_id": "toolu_01D7FLrfh4GYq7yT1ULFeyMV",
    "toolset_name": "browser", "is_error": true,
    "content": "Error: ref_3 is stale or not found on the current page. Re-read the page to get fresh references." },
  { "type": "tool_result", "tool_use_id": "toolu_01Ez4kLb1nQ2vXo8sJ9pWm3c",
    "toolset_name": "browser", "is_error": true,
    "content": "Not executed: an earlier action in this turn failed." },
  { "type": "tool_result", "tool_use_id": "toolu_01FkP8rTz6uYh2mNq4LsXw7v",
    "toolset_name": "browser", "is_error": true,
    "content": "Not executed: an earlier action in this turn failed." }
]
```

All three blocks form the content of one `user` message. Omitting the skipped calls isn't an option, since the Claude API rejects the next request when a call goes unanswered.